A hand-written loop has to notice `stop_reason: "refusal"` and stop sending continue requests on that Claude message thread (beta, header `message-threads-2026-08-12`), because the right response to a refusal is a new thread with the triggering turn removed or reworded. Message threads are conversations that the Messages API stores briefly on the server. Applications that would prefer not to code the restart can rely on the component that opens the new thread after a refusal without being told to: the SDK's message thread helper.